**Q: Checking my reading of GPL v3: if code reaches me with an extra exception attached, I can drop that exception when I pass the code on?**

That reading holds. Under section 7 of the GNU GPL v3.0, reproduced for FFmpeg 7.0.2 in the THIRD_PARTY_NOTICES.md file of anthropics/skills, such exceptions from the License's conditions are called additional permissions. When you convey a copy of a covered work, you may at your option remove any of them from that copy or from any part of it. They may even be written to require their own removal in certain cases when you modify the work. You can also place additional permissions on material you added, provided you have or can give appropriate copyright permission for it.